An infrastructure lead at a game studio has replaced the CA certificate on an MCP tunnel. She wants Anthropic to stop trusting the old one, but she hesitates because she does not want its entry to vanish. Her workaround so far has been copying its fingerprint into a spreadsheet.

Archive Tunnel Certificate, in the Claude API's Tunnels API, does both things she wants. Archiving removes the certificate from the set Anthropic trusts for that tunnel, and the certificate record is retained.

The call is `POST /v1/tunnels/{tunnel_id}/certificates/{certificate_id}/archive`, with the required header `anthropic-beta: mcp-tunnels-2026-06-22`. The Tunnels API is in research preview and may change without a deprecation period. Since her replacement is already added, the old certificate is not the last non-archived one; archiving the last one would make the tunnel reject MCP traffic until a new certificate is added.